**`tool_choice: {"type": "none"}` with preserved thinking**

`tool_choice` set to `{"type": "none"}` turns tool use off for a Claude API request. It is the way to do so in a conversation that replays `thinking` blocks, because `tool_choice` is not part of the prefix that the preserved-thinking check compares today. Keep the `tools` array in the request and never remove it for this purpose.

```json
{"tool_choice": {"type": "none"}}
```